**Q: My user sometimes types "skip the lint step" while Claude is busy calling tools. Do I send that as a system message, like my own one-off nudges?**

No, the two are handled differently on Claude models with preserved thinking, such as Claude Opus 5.5 or Claude Fable 5.1.

Words your user types during a tool loop get added to the user message. A `role: "system"` message is read by Claude as coming from you, the operator.

Your own reminder that applies to a single turn goes out as a system message that clears itself, on a model that accepts system messages. Don't send an ordinary system message and remove it afterward: deleting one makes the thinking after it invalid, and the Claude API request can fail the prefix check with a 400 error.